Choosing trustworthy documents and verifying claims against the sources behind them are two habits asked of people who forecast trial outcomes with Claude's agents. Both follow from one risk: wording inside the supplied files is able to influence what the agents do. A paper or protocol placed in the run folder is read by those agents, so its text can steer them. This caution appears in the safety and privacy notes for clinical-trial-forecast, the skill in Anthropic's anthropics/life-sciences GitHub repository.